# Questions About Zoom Users Who Haven't Authorized Your Zoom App

These answers draw on the guest mode example in the Zoom plugin for Claude, which covers participants who open a Zoom App without having authorized it.

**A participant has a Zoom identity but never authorized the app. What does the app get?**
That person is in the Authenticated state. The Zoom Apps SDK method `getUserContext` supplies a name and a role without personal data, and the app is limited to read-only context.

**What if a feature needs full user data or the whole API set?**
Both belong to the Authorized state, which covers users who have authorized the app. There, `getUserContext` returns full user data and all APIs can be used.

**How does the app find out that authorization succeeded?**
It registers a listener for the `onAuthorized` event, which delivers two values, `code` and `state`. The example sends them as JSON in a POST request to the app's own backend, where the code is exchanged for tokens, and afterwards calls its function for the full-access UI:

```javascript
zoomSdk.addEventListener('onAuthorized', async (event) => {
  const { code, state } = event;

  await fetch('/api/auth/token', {
    method: 'POST',
    headers: { 'Content-Type': 'application/json' },
    body: JSON.stringify({ code, state })
  });

  showFullApp();
});
```

The path `/api/auth/token` is the example's sample route on that backend.

**Can authorization be made mandatory?**
Yes. Meeting hosts can require every participant to authorize before using the app. The setting is in the Marketplace app settings under the "Guest Mode" feature, and once it is enabled, both unauthenticated and authenticated users are shown the authorization prompt immediately.